**Why does Anthropic's site keep saying "platform" and "partner"? I came from a link our coding assistant vendor gave us. Also, will we hear back this week?**

Both words refer to your vendor. The link opens the Verification Portal, which is Anthropic's site for applying to programs such as Enterprise Frontier Safeguards (in beta), and the portal labels the vendor a platform or partner.

Don't plan on an answer within days. Every application gets reviewed by Anthropic, and that review can run for several weeks. Keep in mind who the application is aimed at, too: established organizations whose existence Anthropic can verify from public records.